**Holding a 1M-context model to 200K in Claude Code**

A Claude Code session on a model with a 1M context window can be kept to 200K through auto-compaction, which compacts the conversation once it reaches a threshold. Claude Code handles the cap by itself whenever it recognizes the model as natively 1M. Unrecognized model IDs are treated differently: compaction happens at whatever window Claude Code assumes for them. The variable that normally turns on this 200K behavior is `CLAUDE_CODE_DISABLE_1M_CONTEXT`, set to `1`.